Windows, macOS and Linux are the three operating systems named on the Claude marketplace page of a plugin for searching Reddit posts, analyzing users and exploring communities in Claude Desktop. The page sums up this support with the label "Cross-Platform." The plugin that works on all three is Reddit MCP Buddy.